**Q: The tool arguments in our Cowork events look cut off. I figured OTel gave us the complete input, at least for built-in tools. Wrong?**

Yes, the input has size limits. The `tool_input` attribute of Cowork's `tool_result` OpenTelemetry event holds the tool's arguments serialized as JSON, and it applies to all tools, MCP tools included. Two limits apply: any individual string longer than 512 characters is truncated, and the whole serialized value is capped at about 4K characters. Whether tool inputs are exported at all depends on your content capture settings, which control the content that events carry beyond metadata. Cowork monitoring is offered on Team and Enterprise plans.